Marcus is running an active incident at an online retailer. Checkout is degraded, customers are watching the status page, and the support team wants an internal update too. He has to write something clear quickly, and he cannot afford a wrong message going out unreviewed.

The Rootly plugin for Claude includes `announce` for this job. It drafts a stakeholder-facing status update for an active incident, and it posts that update only after explicit confirmation. The plugin's marketplace listing describes it as useful for incident commanders, the people coordinating a response, who are pushing public-status-page or internal updates. Marcus gets a draft first, reads it, and nothing is posted until he explicitly confirms.